**What a non-Anthropic base URL turns off in Claude Code**

Pointing `ANTHROPIC_BASE_URL` at a host that is not Anthropic's has cost Claude Code users one feature since version 2.1.196. The same feature was already disabled under `CLAUDE_CODE_USE_BEDROCK`, `CLAUDE_CODE_USE_VERTEX` and `CLAUDE_CODE_USE_FOUNDRY`, and the release brought the base-URL case into line with those three. The feature that gets disabled is Remote Control.